Oskar supervises two paralegals at an energy company and has started using Claude Cowork to screen NDAs. The findings are useful, but the write-ups don't look like the team's usual format, and he rereads every line because he can't tell which judgments deserve a second look.

Two small changes improve the draft. First, Oskar drops an example he likes, such as a past triage write-up, into the working folder that holds the playbook and template. Claude then matches its structure and voice. Second, he adds one phrase to the triage prompt:

```
flag anything you're not confident about
```

With that instruction, the draft marks the uncertain points, and Oskar knows where to look first when he reviews it.